**Q: I heard that in Anthropic's example plan the first legacy system is still running in production well past the two-month mark. True?**

No. In the example timeline in Anthropic's Code Modernization Playbook, production cutover is to be achieved by week 8, with the legacy system decommissioned. That milestone closes the weeks 5-8 phase, in which teams complete their first full system migration from on-premise servers to cloud. During those weeks, AI agents handle code translation while preserving exact business logic, generate comprehensive test suites covering edge cases found in production data, create API wrappers for gradual transition and produce documentation that explains every transformation decision.